`truncated: true` is how a server in MCP Events, the Model Context Protocol's Beta event extension, reports a gap. After a disconnect or a restart, the client resubscribes with the cursor (stream position) that it stored from its last delivery. When the server can't serve from that position, it responds with `truncated: true`, and the client then knows that events were skipped.